**Auto mode and the permission checker in Claude Tag**

Auto mode is the mode in which Claude Tag channel sessions and routines (scheduled tasks) run. In auto mode, Claude's permission checker reviews each action and can stop it. The checker runs on Claude Sonnet 5. That holds even when the session or routine under review uses a different model, so the model chosen for a Slack channel's work doesn't change which model checks its actions.